A paralegal supports several attorneys, and most of their requests end the same way: "Send it to me as a spreadsheet." Anthropic's claude-for-legal repository has four Excel-facing skills that produce workbooks, each with its own layout.

For a tabular review, `corporate-legal:tabular-review` writes a multi-sheet `.xlsx` file that includes a sources sheet. When a litigator needs a claim broken into its parts, `litigation-legal:claim-chart` writes an element-by-element claim chart with citation columns. The corporate team's compliance register comes from `corporate-legal:entity-compliance`, which includes deadline columns. If the commercial lawyers ask which contracts have to be cancelled soonest, `commercial-legal:renewal-tracker` exports the renewal register sorted by cancel-by date. The README says these workbooks open cleanly. Like every output of the plugins, they are drafts that an attorney has to review.